**Q: TypeScript, `new WorkPoller()`, self-hosted Managed Agents. Where's the session credential and how does the worker get it?**

Read the `secret` field on each work item the poller claims. Python's `work.poller()` uses the same field name, while Go's `environments.NewWorkPoller()` exposes it as `Secret`. Claude Managed Agents is in beta (header `managed-agents-2026-04-01`).

Two routes deliver it to the worker that runs the session. One is to set `ANTHROPIC_WORK_SECRET` in the environment of that session's sandbox. The other is to pass it as an argument:

| SDK | Argument | Method |
| --- | --- | --- |
| TypeScript | `workSecret` | `handleItem()` |
| Python | `work_secret` | `handle_item()` |
| Go | `WorkSecret` | `HandleItem()` |

Whichever route you choose, keep the value out of your logs.